**Q: I'm a new grad student trying the bio-research plugin. Someone said Claude will ask about my personal motivations while helping me evaluate a project. What does it ask?**

That happens in Phase 7, "Value System Discussion," of the Optimization Function Selection reference in the plugin's scientific-problem-selection skill from Anthropic. The skill directs Claude to discuss your belief system about what matters, using four reflection questions:

1. What drives you: discovery and understanding, enabling others, solving problems or building things?
2. What would make you proud: a paper in Cell/Nature/Science, a tool used by hundreds of labs, a treatment reaching patients or opening a new field?
3. How do you want to be remembered, for example "Discovered X" or "Solved problem W"?
4. Whose approval matters, such as senior scientists in the field or practitioners who use tools?